`desktopMcpServersListScope` is a string setting that can be placed only in managed settings. It decides where the Claude desktop app checks the MCP servers that users add to it against an organization's managed `allowedMcpServers` and `deniedMcpServers` lists. The values are `"code"`, `"all"` and `"off"`, and leaving the key unset counts as `"code"`. It requires Claude Desktop v6.28899.2 or later.